The Compliance API's file and artifact endpoints for Claude Enterprise work by ID, and files and artifacts aren't listed independently. The exception is List code artifacts, which returns artifacts such as Claude Docs documents. Every other ID comes from one of two places: the `files`, `generated_files`, and `artifacts` arrays on each message from the chat messages endpoint, or the project attachments endpoint for project-level uploads.